Either side can end the long-lived Server-Sent Events stream that delivers change notifications in the Model Context Protocol (MCP) Streamable HTTP transport, revision 2026-07-28, and it stays open until the client or the server does so. The client obtains this stream by POSTing `subscriptions/listen` with a notification filter. Before any change events such as `notifications/resources/updated` flow, the server sends one opening message on the stream, named `notifications/subscriptions/acknowledged`.